**Scoring whether Claude's regular expression compiles**

A regular expression written by Claude counts as syntactically valid if it compiles. In a Python code grader, the test is `re.compile(text.strip())` from the built-in `re` module: a pattern that compiles is worth 10 points, and one that triggers `re.error` is worth 0. A prompt evaluation that uses code-based grading wraps this test in a function called `validate_regex`.

```python
import re

def validate_regex(text):
    try:
        re.compile(text.strip())
        return 10
    except re.error:
        return 0
```